**Can the AI Visibility - Automations.app plugin tell me our brand's overall rank in AI answers?**

It does not claim a universal ranking. The relevant skill in AI Visibility - Automations.app, a plugin in the Claude marketplace, is ai-visibility-answer-position. The plugin's listing says that this skill is there to "Classify documented recommendation placement without claiming a universal AI ranking." In other words, its subject is the position that a recommendation holds in answers that have been documented, and it sorts that placement into classes. It stops short of presenting the result as one ranking that holds for AI in general.